In the config file of a podcast show-notes generator sits the string `claude-opus-5`, copied in by a teammate who has since left. The developer who inherited the tool wants to know how such names work. Does the string always refer to one fixed version of the model, and how would he tell? He has been guessing from the shape of the name.

Claude Platform answers this kind of question on its "Model IDs and versioning" page, which explains how model IDs, aliases, and pinned snapshots work:

https://platform.claude.com/docs/en/about-claude/models/model-ids-and-versions

A model ID is the string that identifies a model on a given platform, and it can vary between platforms. Claude Opus 5 is `claude-opus-5` on the Claude API, `anthropic.claude-opus-5` on Amazon Bedrock, and `global.anthropic.claude-opus-5` on Amazon Bedrock (bedrock-runtime). For what aliases and pinned snapshots are, he should read that page before editing the config.